After running the tools that Claude asked for in a Messages API response, an application reports each output against the call that requested it. For every `tool_use` block, it builds a dictionary that refers to that block's ID, where `output` stands for what the tool returned:

```python
{"type": "tool_result", "tool_use_id": block.id, "content": output}
```

These dictionaries are collected in a list, `results`, and added together with `messages.append({"role": "user", "content": results})`. The Claude Python SDK types each entry as `ToolResultBlockParam`.